**Giving a teammate the details it can't see**

Anything you discussed with the lead of a Claude Code agent team is missing from a new teammate's context, although CLAUDE.md, MCP servers, and skills load automatically. A security reviewer therefore benefits from being told where to look (`src/auth/`), what to focus on (token handling, session management, input validation), what is true of the app (JWT tokens stored in httpOnly cookies), and what to return (issues with severity ratings). Those specifics belong in the spawn prompt. Agent teams are experimental and require `CLAUDE_CODE_EXPERIMENTAL_AGENT_TEAMS=1`.